A data engineer at a publishing house is designing a table for the items that Anthropic flags for her organization to review. She wonders where the API keeps the information that belongs to one kind of item only, and how many kinds she has to plan for.

The answer in Anthropic's beta Compliance review API is `BetaComplianceReviewItemDetails`, which holds what is particular to one kind of review item. A single variant is listed for it:

```
BetaComplianceReviewItemDetails = BetaComplianceReviewMessageDetails
```

Her schema therefore needs to cover one details type, `BetaComplianceReviewMessageDetails`. That matches what the Get Review Item endpoint, `GET /v1/compliance/review/items/{item_id}`, fetches: a message that Anthropic flagged, with its request and response.